Identical instructions, identical model, and still no reuse: that is the puzzle facing a developer of a spreadsheet-formula assistant. A small startup script primes `claude-opus-5-6` with the function reference, but it omits the reasoning-depth settings that live requests carry.

Those settings matter for cache pre-warming on the Claude Messages API, where a `max_tokens: 0` request fills the prompt cache ahead of users. The thinking configuration and `output_config.effort` are rendered into the prompt, so a pre-warm with a different configuration can write an entry that real traffic never hits. The fix is to give the pre-warm the same thinking configuration and the same `output_config.effort` as the follow-up requests, for example by building both calls from shared values. One limit applies: a `max_tokens: 0` request with extended thinking (`thinking.type: "enabled"`) is rejected with an `invalid_request_error`.